The TTL (time to live) in Claude API prompt caching is how long a cached prefix remains usable, with a default duration and a 1-hour option. Choose it from the distribution of start-to-start gaps between requests, not from their average. The measurement runs from the start of one request to the start of the next because the time the model spends generating a response counts against the TTL.